Claude Frontier Academy, the Anthropic program in which organizations nominate their strongest people to build hands-on skills with Claude, starts with Anthropic's enterprise customers and partners. Anthropic says the Academy will grow to serve more roles over time. Its first program, the Frontier Deployed Engineer Residency, is for hands-on software engineers.